**Messages API availability and data handling**

The Messages API, which gives direct prompting access to Claude, is available on every Claude model. It is eligible for zero data retention, with restrictions that apply to Covered Models. It is also eligible for HIPAA readiness. The endpoint that these data handling statuses apply to is `/v1/messages`, which serves standard API calls for generating Claude responses.